**Q: Just checking my understanding: if I add the agent toolset to a Managed Agents agent in Terraform and say nothing about permissions, the default policy is `always_allow`?**

Yes. In the `anthropic_beta_agent` resource of the Anthropic Terraform provider, `tools.agent_toolset_20260401.default_config.permission_policy` is the default permission policy for tools. It controls whether tool calls are auto-approved or require confirmation, and it defaults to `always_allow`. A bare entry such as this one therefore gets `always_allow` as its default policy:

```terraform
tools = [{ agent_toolset_20260401 = {} }]
```

The other two options for this block are `always_ask` and `auto`. To choose `always_ask` as the default, put this inside `agent_toolset_20260401`:

```terraform
default_config = { permission_policy = { always_ask = {} } }
```